# Questions about moving Claude Code commands to skills

**Do files in `.claude/commands/` still work?**
Yes. A Markdown file there is Claude Code's older command format and keeps working. Its frontmatter, the YAML block between `---` markers, supports the same fields as a skill's, with two exceptions: `name` and `paths`.

**Why choose a skill for new work?**
A skill is a folder containing `SKILL.md`, and it can also hold supporting files such as scripts. Converting a command means moving it into a folder, whose name becomes the command, so `/deploy` stays the same:

```bash
mkdir -p .claude/skills/deploy
mv .claude/commands/deploy.md .claude/skills/deploy/SKILL.md
```

**Who gets the converted skill?**
The path `.claude/skills/<skill-name>/SKILL.md` in a repository is the project location. Sessions in that repository load it, and teammates receive it once it is committed. For a project's cloud threads, check which threads load it.

**Can a session in a different directory borrow it?**
Pass the directory that holds the skill with `--add-dir` when you launch Claude Code. Any `.claude/skills/<skill-name>/SKILL.md` inside that directory loads for that session.

**Are some names off limits when renaming?**
Outside a plugin, Claude Code refuses to load a skill folder or a command file called `anthropic-skills`, or anything whose name begins with `anthropic-skills:`. Also outside a plugin, a skill folder fails to load when its name contains a character such as `<` or a zero-width space. If a freshly converted skill doesn't appear, inspect the folder name for these problems.